To get a Claude Desktop MCP server whose name contains a space or period into Claude Code, give it a name built from letters, numbers, hyphens, and underscores. You can register it yourself under such a name using `claude mcp add` or `claude mcp add-json`. Or change the name at its origin, in `claude_desktop_config.json`, and repeat the import. Either approach addresses the "Invalid name" reason that `claude mcp add-from-claude-desktop` reports.